**Every single plugin endpoint returns 404 for us, even listing marketplaces. Wouldn't the API say so if we weren't allowed to use it?**

Not in this case. The Plugins API answers `404` for a resource that isn't found, and it gives the same status when the API is not enabled for your organization, so the endpoints read as nonexistent. A `404` on everything, lists included, fits that second cause.

Being the wrong type of organization looks different. The Plugins API is for Claude Enterprise organizations only, and an organization that is not Claude Enterprise receives `400` with this message:

```
this endpoint is not supported for this organization type
```